**Q: Some of our Claude Code settings seem dead in Claude Desktop. I thought the app honored everything the CLI does. Should I strip them out?**

Leave them set, because they still apply in the terminal. The Code tab replaces the terminal interface, so in a local session some keys have a different effect or no visible one. Three examples:

- `awaySummaryEnabled` has no effect.
- `askUserQuestionTimeout` doesn't apply, so a question from Claude stays open for a user to answer.
- `showClearContextOnPlanAccept` gives users no clear-context option when they approve a plan.

Other keys behave differently too, including `defaultShell`, `fileSuggestion` and `modelPicker`.